**A successful response showing zero spend for a busy workspace**

When a filtered report on Claude spend succeeds yet comes back empty, check the filter values before concluding that nothing was used. The legacy Usage and Cost API rejected an unknown workspace or API key ID with an error, but the beta Usage and Cost Analytics API lets such an ID match nothing, and does the same for a mistyped name in `models[]`. While reviewing the request, confirm that no list exceeds 100 values and that the old `context_window[]` has become `context_windows[]`.